**Keeping simple subagent work off Opus in Claude Code**

Switching a Claude Code session to Opus affects more than the main conversation. Any subagent (a helper that Claude Code delegates tasks to) that inherits the session's model moves to Opus as well. For subagent tasks that are simple, the recommended approach is to name the model explicitly in the subagent configuration, using this line:

```text
model: haiku
```